A support agent or tutoring solver built on Claude Managed Agents (beta) handles questions one by one and should produce each answer on its own. Additional checkers, voters or auditors multiply the cost of every answer, so they are added only if the user explicitly requests one. That guidance stays in force even though dynamic workflow runs have a quality technique that looks similar. The technique, a second agent's review, applies to the items a run processes and not to single-question answers.